Steady-state cost tuning applies when an app already runs on a current-generation Claude model with a tuned prompt and only needs trimming. The procedure sweeps effort downward from the current setting and always adds one probe of the next model tier up at low effort. That probe closes a blind spot: a bottom-up sweep that finds quality fine and cost high never escalates, so a cheaper and better cell one tier up would go untested.